# Comparison: read share and cost saving are different prompt caching measures

Two kinds of percentage describe prompt caching on the Claude API, and both often fall in the eighties, which makes them easy to confuse.

**Cache-read share** is the fraction of input tokens read from the cache. Anthropic aggregated first-party API usage over the 14 days ending August 23, 2026. An organization-day qualified as an agent loop if caching was used and it made at least 10 requests with tool definitions and tool results, whose prompts averaged 9 or more prior tool calls. Across 303,003 organization-days from 106,487 organizations:

- The median share was 84.2% and the upper quartile 91.7%.
- The top decile began at 95.9% for coding, and at 94.2% to 94.8% for support, research, data and other agents.
- Roughly 72% of coding organization-days reached 80% or more.
- In a six-hour sample, coding requests with 25 or more prior tool calls were 92% read, 7% written and under 1% uncached.

**Cost saving** is the drop in the bill, output tokens included. It comes from a controlled 20-issue triage job:

| Model | Without caching | With caching | Saving |
| --- | --- | --- | --- |
| Claude Sonnet 5 | $3.36 USD | $0.57 USD | 83% |
| Claude Opus 5.5 (`medium` effort) | $6.93 USD | $1.02 USD | 85% |
| Claude Sonnet 5.5 | $3.70 USD | $0.51 USD | 86% |

Only the Claude Sonnet 5 row was run both ways. The other two take recorded token counts from unpaused 5-minute-cache sessions and charge every input token at the input price to obtain the uncached amount.

Use the share to judge whether an agent loop caches well, and the saving to estimate money.